Claude in Chrome, the Anthropic product that lets Claude take actions in the browser, is subject to administrator control in Enterprise organizations. Anthropic's general availability announcement stated that "Enterprise admins control whether Claude in Chrome is on for their organization." The product is available on every paid plan, and in an Enterprise organization the admins decide whether it is turned on.